`cleanup` is the shutdown method of `MCPClient` in the Rust version of the Model Context Protocol (MCP) "Build an MCP client" tutorial. It stops the MCP session and the child process that runs the MCP server. The method takes the session out of `self.session` if one exists, cancels it, discards the result of the cancellation, and returns `Ok(())`.

```rust
async fn cleanup(&mut self) -> Result<()> {
    if let Some(session) = self.session.take() {
        let _ = session.cancel().await;
    }
    Ok(())
}
```